Two runs of a research assistant gave very different answers, and the product manager at an education company suspects they were set up differently. His team keeps a hand-edited spreadsheet of prompts that nobody trusts.

The session itself holds the configuration. When the Claude API's beta Get Session endpoint (`GET /v1/sessions/{session_id}`) returns a Managed Agents session, it embeds an `agent` object describing that session's agent. The object has `id` (such as `agent_...`), `name`, `description`, `system`, `model`, `tools`, `skills`, `mcp_servers`, `execution_identity`, `multiagent`, `type: "agent"` and `version`. An excerpt from the example response:

```json
"agent": {
  "id": "agent_011CZkYpogX7uDKUyvBTophP",
  "name": "My First Agent",
  "execution_identity": { "type": "service_account" },
  "multiagent": null,
  "type": "agent",
  "version": 1
}
```

He fetches both sessions and compares their `agent` objects, beginning with `version`, `system` and `model`.